Managing a product and managing its users happen at different granularities in the Claude Managed Agents beta. Your product corresponds to the `agent` resource, while each user is handled through the `session` resource. What makes this separation possible is where end-user credentials get attached: the vault reference, which points to a user's collection of registered credentials, is passed per session at creation time.